A freelance video editor has watched AI tools produce striking single clips that never turn into anything a client would accept. Before trying Runway's agent, he asks whether people there end up with complete videos or just loose fragments.

Anthropic's case study on Runway reported a measure that speaks to this. Since July, the share of video sessions in Runway Agent, Runway's Claude-based creative agent, that become a finished piece rose about 20%. Here a finished piece has a specific meaning: multiple shots plus voice, music or an edit. A single clip on its own would not count. The figure describes an increase in that share since July and does not state what the share itself is, so the editor learns that completed multi-shot work became more common in Agent sessions, without learning how many sessions end that way.